After a reorganization, a finance systems administrator finds that the package of tools Claude uses in Slack is still labeled "Support tools", although billing staff now rely on it too. He worries that changing the label will wipe its description.

It won't. In the Claude Tag API (beta, for Claude Enterprise organizations), a bundle is renamed by posting the new name to the bundle's own URL, and fields that are left out keep their values:

```bash
curl -X POST \
  "https://api.anthropic.com/v1/organizations/claude_tag/bundles/$BUNDLE_ID" \
  -H "content-type: application/json" \
  -H "x-api-key: $ANTHROPIC_API_KEY" \
  -H "anthropic-version: 2026-10-21" \
  -H "anthropic-beta: experimental-claude-tag-2026-10-21" \
  -d '{"display_name": "Support and billing tools"}'
```

`BUNDLE_ID` is the `id` returned when the bundle was created. He can update `description` and `instructions` with the same request by including those fields.